**Stop Work on Google Cloud (Anthropic managed)**

Google Cloud (Anthropic managed) exposes the beta Stop Work endpoint, which stops a work item in a self-hosted environment, under `claude.googleapis.com`. The URL includes the project, the `global` location and the workspace before `/invoke/v1/environments/`. Authentication uses a bearer token printed by `gcloud auth application-default print-access-token`.

```bash
curl https://claude.googleapis.com/v1/projects/$ANTHROPIC_GOOGLE_CLOUD_PROJECT/locations/global/workspaces/$ANTHROPIC_GOOGLE_CLOUD_WORKSPACE_ID/invoke/v1/environments/$ENVIRONMENT_ID/work/$WORK_ID/stop \
    -H 'Content-Type: application/json' \
    -H 'anthropic-version: 2026-10-21' \
    -H 'anthropic-beta: managed-agents-2026-04-01' \
    -H "Authorization: Bearer $(gcloud auth application-default print-access-token)" \
    -d '{}'
```